# What an `anthropic.session.turn` span records

In Claude Managed Agents, a turn is the work that an agent does on a session thread for one trigger, such as a message. The Claude API emits one OpenTelemetry span per turn, named `anthropic.session.turn`, and sets its `gen_ai.operation.name` to `invoke_agent`.

**Who did the work.** Four attributes describe the agent that runs the turn's thread: `gen_ai.agent.id`, `gen_ai.agent.name`, `gen_ai.agent.description` and `gen_ai.request.model`. An agent without a description produces a span without `gen_ai.agent.description`.

**How it ended.** `anthropic.session.turn.stop_reason` copies the `stop_reason.type` of the `session.thread_status_idle` event, for example `requires_action`. A thread that didn't go idle leaves the attribute off. When a turn fails, `error.type` holds the `error.type` of the `session.error` event that ended it.

**What was said.** Three attributes are marked as Content. Each is a JSON string that follows an OpenTelemetry schema:

| Attribute | Schema | Holds |
| --- | --- | --- |
| `gen_ai.system_instructions` | `SystemInstructions` | The system prompt in effect for the turn, only on a thread's first turn |
| `gen_ai.input.messages` | `InputMessages` | User messages, tool results, `system.message` events, and messages from other threads |
| `gen_ai.output.messages` | `OutputMessages` | The agent's messages, tool uses, and tool results |

**The advisor exception.** A turn on an advisor thread fills the span differently. Its `gen_ai.agent.name` is the fixed value `anthropic.advisor`, and its `gen_ai.request.model` is the advisor's model. Four attributes are absent there: `gen_ai.agent.id`, `gen_ai.agent.description`, `gen_ai.system_instructions` and `gen_ai.input.messages`.